A Cowork plugin package, the bundle of skills, connectors, agents, or hooks that extends Claude, has two default limits. Its size can be up to 200 MB, measured uncompressed. Its file count can be up to 20,000. A package needs to stay within both, so a small package with too many files is still over a limit.